**We already have email addresses from an old list, and our last checker marked a lot of them "catch-all" and gave up. Can Enrichley check those without running a search, and what does it cost?**

Yes. The Email Validation feature of the Enrichley plugin for Claude can be used on its own to check existing addresses, with no company or people search beforehand. Enrichley says that this includes catch-alls that other tools leave labeled "catch-all". Standalone single-email validation costs 1 credit per check. It comes without a separate quote or confirmation, unlike Enrichley's paid search and enrichment runs, so you will not see an approval step before that credit is spent.